**Extension won't install, or Claude can't reach a site at work**

On a Team or Enterprise plan, trouble installing or using Claude in Chrome is something to raise with the organization's admin. That person decides if the extension is turned on for the organization at all. The admin may also have limited the websites open to Claude by setting up allowlists and blocklists. These two settings, extension availability and site access, are part of the Claude in Chrome admin controls.